A fallback on Claude Sonnet 5.6 or Claude Sonnet 5.5 is what happens when a safety classifier flags a request and Claude re-runs it on another Sonnet model in the same conversation. This automatic model switching is active by default in the Claude apps and Claude Code; on the Claude API, customers must opt into and configure fallbacks. When the switch occurs in the main conversation, a notice appears and the response is labeled with the model that answered. The model picker then stays on the fallback model for the rest of the chat.